**Do web settings reach tools from an MCP server?**

They do not. In Claude Managed Agents (beta), the web settings offered on `web_search` and `web_fetch` have no application to tools supplied by a Model Context Protocol (MCP) server. A second difference from the built-in agent toolset shows up in the shape of a per-tool item, which carries no `type` field:

```json
{ "name": "get_issue", "enabled": true }
```

Items of this shape are MCP tool entries, listed in the `configs` array of an `mcp_toolset`.